**Q: I'm new to the PDF Viewer plugin and a bit nervous about Claude scribbling all over my document. Do I hear the plan before anything goes on the page?**

In the default workflow, you do. The `/pdf-viewer:annotate` command, in the PDF Viewer plugin from Anthropic's anthropics/knowledge-work-plugins repository, tells Claude to describe its planned annotations first. The command's sample proposal reads: "I'll highlight the termination clause on page 2, add a note 'Review 30-day window' next to it, and stamp page 1 as DRAFT. Sound good?" On your approval, Claude is told to call the `interact` tool with batched commands: `add_annotations` to place the markup, plus `get_screenshot` of the affected page. The proposal is skipped in manual mode, which applies when you give explicit instructions.